The `/review-contract` skill, in the Legal plugin of Anthropic's knowledge-work-plugins repository, sets out what Claude must provide for a RED (Escalate) deviation, its most serious clause rating. Claude is told to explain the specific risk that makes the clause a RED flag. It describes what the standard market position looks like and offers market-standard alternative language. It estimates the business impact and potential exposure, and it recommends an escalation path.